**Worked example: sorting one team's Claude tools by ZDR status**

Four colleagues belong to a Commercial organization, meaning one under Anthropic's Commercial Terms of Service. The organization has legacy zero data retention (Legacy ZDR), under which Anthropic does not store prompts or responses at rest once the API response is returned, except where needed to comply with law or combat misuse. Each colleague uses Claude differently.

| Person | Usage | Result |
|---|---|---|
| Ana | Claude Code with the organization's API key | Covered by Legacy ZDR |
| Ben | Claude Code on his personal Max plan | Not covered |
| Chloe | The Claude Teams product interface | Not ZDR-eligible |
| Dev | Claude for Excel | Not currently ZDR-eligible |

Ana qualifies because her API key comes from a Commercial organization and not a consumer Claude account. One carve-out applies to her. If metrics logging is enabled in Claude Code, productivity data such as usage statistics is exempt from Legacy ZDR and may be retained.

Ben runs the same program as Ana and gets the opposite result. Claude Free, Pro, Max, and Ultra are consumer plans, and Legacy ZDR excludes them whether the customer uses Claude's web, desktop, or mobile apps or Claude Code.

Chloe's answer would not change on the Claude Enterprise product interface, which is also ineligible. The single exception is Claude Code on Claude Enterprise. It has a ZDR offering of its own, separate from Legacy ZDR, that only qualified Claude Enterprise accounts can obtain and that Anthropic must enable separately.

Dev's case is the simplest: the organization's Legacy ZDR arrangement does not extend to his work in Claude for Excel.